`npm install @anthropic-ai/foundry-sdk` installs the Anthropic SDK for Microsoft Foundry, the TypeScript library for accessing the Claude API via Microsoft Azure AI Foundry. The package sits in the `@anthropic-ai` scope on npm. Once the command has run, the project can import the `AnthropicFoundry` client class from the package.

```bash
npm install @anthropic-ai/foundry-sdk
```